**Q: Security-minded question: what's the actual risk that the "skill directory only" rule for Claude API skill report builders is guarding against?**

The concern is a script that runs without anyone looking at it each time. A report builder (`build-report.mjs` or `build-report-lite.mjs`) is executed unattended every round under the user's standing approval, so whatever that file contains runs with it. Location determines how easily the file can change. The skill directory lies outside the project, so a write there still goes through a permission prompt. A write in the current working directory can land silently. For that reason builders are run only from the extracted skill directory, and a `build-report.mjs` found in or copied into the project is not run.